**Q: I saw "[Retiring]" in front of the QuickBooks connector in Claude. When does it actually go away?**

It happens in two steps. The listing for the "[Retiring] Intuit QuickBooks" connector on the Claude marketplace says it will be removed from the directory on Dec 22, 2026. It will then stop working in January 2027. The December date concerns the listing's presence in the directory, while January 2027 is when the connector itself ceases to function. The listing names no specific day in January. Anyone who wants to keep using QuickBooks in Claude is pointed to a replacement connector, "Intuit QuickBooks", or "Intuit Accountant Suite [Beta]" for accountants.